**Pinning hides newer versions but not older ones in Claude Code**

Pinning a model on Amazon Bedrock or Google Cloud's Agent Platform does not reduce users' choices to that single version. By default, a row for a newer version stays out of sight unless the session started on that version or is running it now. Older versions can remain selectable, even ones the organization hasn't enabled with its provider. As an example, from Claude Code v2.1.345, a Bedrock pin of `us.anthropic.claude-opus-4-8` still leaves **Opus 4.7** and **Opus 4.6 (1M context)** in the `/model` picker.